A film crew's scheduling tool has one model lay out the shooting days and a second model offer guidance along the way. The developer updated the top-level model ID to `claude-fable-5-2`, left everything else alone, and now gets 400 errors.

This setup uses the advisor tool, which is in beta. The model doing the work is the executor, and the model giving guidance is the advisor, which has its own `model` value. A Claude Fable 5.2 executor accepts exactly two advisors, Claude Fable 5.2 and Claude Mythos 5.2, and any other advisor returns a 400 error.

The fix is to set the advisor's `model` to `claude-fable-5-2` or `claude-mythos-5-2` in the same change that updates the executor. Claude Mythos 5.2 is available only to organizations verified through Anthropic's verification programs.